**I'm new to this. How does Anthropic's 2026 State of AI Agents Report explain what makes an "agent" different from ordinary software?**

The foreword of The 2026 State of AI Agents Report draws the line at who initiates the work. Traditional software waits for human input. An AI agent, in Anthropic's description, reasons through problems, makes decisions and takes action autonomously. The work it handles ranges from multi-step coding workflows to cross-functional business processes. Anthropic also said in the foreword that agents had changed status over the previous several months, moving from experimental technology to infrastructure that enterprises use in production.